Checking eligibility before any deployment work means looking at both the organization and its servers. Does each MCP server require OAuth, use Streamable HTTP as its transport, and fit the limits for MCP servers? Is the organization on the Enterprise plan, located in a supported region, and does it have an Owner? One more item comes from the Anthropic account team on request: access to MCP tunnels, the Claude Enterprise feature through which those servers are added as connectors.